**Q: I fixed our collector, but my Anthropic telemetry destination still shows `last_error`. That means deliveries are still failing, doesn't it?**

A: Not necessarily. On `anthropic_beta_telemetry_destination` in the Anthropic Terraform provider, `delivery_health.traces.last_error` describes the most recent failed delivery, and `last_error_at` gives its time. The two always change together, and a later successful delivery doesn't clear them, so an old message can remain after the problem is gone.

Compare the timestamps instead. `last_success_at` is the time of the most recent successful delivery, and if it is later than `last_error_at`, a delivery has succeeded since that failure.